Reviewing a pull request for a home-renovation estimator, a developer spots a dated string in a Claude API call and asks whether it is leftover clutter. The call shortens long quoting chats while keeping Claude's recent reasoning.

The string, `compact-2026-09-04`, is a beta header. Beta headers give developers access to experimental features and new model capabilities before those become part of the standard Claude API. This one is required for compaction with preserved thinking, where the API summarizes older messages and thinking blocks in later turns can stay valid. That feature is in beta on select models, such as Claude Fable 5.1, so the header must stay.

In the Python SDK, beta headers are passed as a list to the `betas` argument of `client.beta.messages.create`, for example `betas=["compact-2026-09-04"]`. The list can hold several headers when a request uses more than one beta.